**Analysis document versus trial card: two outputs of the trial_checklist_condense prompt**

In the Clinical Trial Forecast skill (anthropics/life-sciences repository), the prompt `trial_checklist_condense.md` has Claude summarize one trial's answered items. It asks for four things in return: `analysis_markdown`, `card_markdown`, a `key_facts` list and a `gaps` list. The two Markdown outputs describe the same trial at very different lengths.

| | `analysis_markdown` | `card_markdown` |
|---|---|---|
| What it is | The trial's analysis document | The trial's card |
| Word limit | 2,500 words | 250 words |
| Opening | Title line: NCT · acronym · asset (mechanism) · sponsor · phase · status | Bold heading: NCT / acronym — asset (mechanism), sponsor |
| Body | One section per worker group, in the order the prompt supplies | Fields separated by "·" |
| Style | Tight narrative, with short tables where needed | Packed with numbers |

The analysis document gives room for explanation. Each worker group's section narrates what the items established, including numbers and citations, and mentions confidence where it is not high. When the items returned tabular data, for example arms and doses, endpoints, per-arm responder counts as n/N, adverse event rates or discrepancies, the section adds a short table.

The card has one tenth of that word allowance. The prompt explains why it should be dense with figures: "cards are what later agents search."